Two products at an architecture firm share Claude Platform on AWS: a chat tool that answers questions on building specifications, and a background agent that drafts material schedules. Both accumulate long histories, and one developer must pick models for each.

Compaction, which swaps older context for a summary, is in beta on this platform for both the Messages API and Managed Agents. The chat tool opts in on the Messages API with a `compact_20260112` edit and the `compact-2026-01-12` beta header. The background agent, on Managed Agents, has compaction always on.

Either product can use Claude Fable 5.2, 5.1 or 5, Claude Opus 5.6, 5.5, 5, 4.8, 4.7 or 4.6, Claude Sonnet 5.6, 5.5, 5 or 4.6, or Claude Haiku 5.5. Only the Managed Agents side also accepts Claude Haiku 4.5. Compaction on Claude Platform on AWS lists no Claude Mythos model.